**Q: Ops handed me a service-account JSON file. How do I make the Python client for Claude on Google Cloud use that exact file?**

Build a credentials object from the file and pass it as `credentials` to `AnthropicGoogleCloud`, the Anthropic Python SDK client for Claude Models on Google Cloud (Anthropic managed). Load the file with `google.oauth2.service_account` and the `cloud-platform` scope:

```python
from google.oauth2 import service_account
from anthropic import AnthropicGoogleCloud

credentials = service_account.Credentials.from_service_account_file(
    "service-account.json",
    scopes=["https://www.googleapis.com/auth/cloud-platform"],
)

client = AnthropicGoogleCloud(
    location="us-central1",
    workspace_id="wrkspc_...",
    credentials=credentials,
)
```

The example has no `project` argument because the project is taken from the service account when you omit it. Explicit credentials take priority over Application Default Credentials and are refreshed as needed.